A platform engineer at a logistics firm configured a company MCP server for all staff. The server lives at one address, its sign-in page lives at another, and the gateway expects the same custom headers on both. He wants to know whether this arrangement survives the next app update.

It needed attention before Claude Desktop v18.35363.2 (2026-12-04). For third-party deployments, that release changed `managedMcpServers`, the setting that holds administrator-managed MCP server entries. An entry's `headers` and its `headersHelper` output go only to the scheme, host and port of the entry's `url`. A sign-in address that differs in any of the three doesn't receive them.

The engineer had two choices, to be completed before computers updated: serve the sign-in address at the same scheme, host and port as the `url`, or exempt that address at the gateway.